Text about a Model Context Protocol (MCP) server goes in different places depending on who it is for. Guidance for the model, such as the order in which to call the server's tools, belongs in `instructions`, returned in the `server/discover` result, although the model may not see or obey it and the server's code still has to enforce limits. Text intended for display and for logs belongs in `description` inside `serverInfo`. This split applies to protocol version 2026-07-28.